A request that uses extended thinking, meaning the deprecated `thinking` type `"enabled"` with `budget_tokens`, still works in the Claude Messages API on Claude Opus 4.6 and Claude Sonnet 4.6. The same setting sent to Claude Opus 4.7 or Claude Opus 4.8 comes back as a 400 error. Dropping the `thinking` field doesn't keep thinking active, since these four models default to off. The value that makes any of them think adaptively is `{"type": "adaptive"}`, and `{"type": "disabled"}` is accepted when thinking should explicitly stay off.